The harness-integrity gate in a non-JavaScript eval runner for the Claude API skill is a sha computed over the runner file plus `_state.json.harness_paths`. On a mismatch the runner refuses to run, and it stays blocked until the user re-approves the harness. An AI agent working on the Claude app eval never gives that approval itself. The rule matches the one for `--approve-harness` in the skill's JavaScript scaffold, `runner-scaffold.mjs`.